# How to set, clear and celebrate with the Theme examples plugin

These steps cover the commands of Theme examples, a plugin in Anthropic's `claude-plugins-official` repository that paints scenes behind the Claude Code desktop window and doubles as sample code to read, copy and change.

**1. Turn off the older copy.** If a plugin named `desktop-themes` is installed, switch it off before starting. Both plugins request the same two command names. Themes chosen in `desktop-themes` are not carried over.

**2. Browse the themes.**

```
/custom-theme
/custom-theme list
```

The first command opens a card showing every theme with a preview button. The second names all twenty. Both arrange the themes under the kind of window, light or dark, that each is made for. For keyboard-only use, note that Escape does not dismiss the card. Its close button does, as does choosing a theme on it, and closing it leaves focus away from the prompt field.

**3. Apply a theme.**

```
/custom-theme <name>
/custom-theme <name> session
```

Without `session`, the theme goes to the project, and the project's other open sessions that have no choice of their own pick it up at their next turn. With `session`, only the current session changes. Type the name as the list prints it or as its title; upper or lower case makes no difference.

**4. Clear a theme.**

```
/custom-theme off
/custom-theme off session
```

The first clears the project's theme, with other open sessions lacking their own choice clearing at their next turn. The second clears this session alone and leaves the project's theme in place.

**5. Control the fireworks.**

```
/fireworks
/fireworks auto off
/fireworks auto on
```

`/fireworks` launches a short show over the theme, and another trigger is Claude saying "merged". Only one show runs at a time. The `auto` commands switch the "merged" trigger off and on; `/fireworks` keeps working either way.